**Q: I want to share a few Cowork plugins with collaborators. I was told the only route is publishing to the public catalog. Is that right? Our code isn't all on GitHub, either.**

Publishing isn't required. A Git repository that contains plugin packages can act as a Cowork marketplace, meaning a place that plugins are browsed and installed from, so you can share them without going through the public catalog.

For a marketplace that you add yourself, repositories on GitHub are supported, and that includes GitHub Enterprise. GitLab and Bitbucket also work, provided the repository is public. Distributing plugins to everyone in a Team or Enterprise organization takes a different path: an Owner syncs the repository from organization settings.